**Trailing dots and capital letters in Claude Code HTTP hook hostnames**

An HTTP hook whose hostname is written `hooks.example.com.`, with the final dot of a fully qualified domain name, counts in Claude Code as having the host `hooks.example.com`. DNS regards those two spellings as the same, and Claude Code follows it. Uppercase and lowercase letters in the hostname are likewise not distinguished. Both rules describe how Claude Code matches hostnames against the patterns in `allowedHttpHookUrls`, the allowlist for HTTP hook URLs.